# Worked Example: A Two-City Weather Question Through MCP Sampling

This example traces Model Context Protocol (MCP) sampling, in which a server obtains model output through the client, under protocol version `2026-07-28`. That version deprecates sampling: new implementations SHOULD NOT adopt it, and existing ones SHOULD switch to direct LLM provider API integration.

The client opens with `tools/call` (id 1). The server needs more information, so it answers with an `InputRequiredResult` carrying a `sampling/createMessage` request. The request holds the message "What's the weather like in Paris and London?" and a `get_weather` tool.

Before anything reaches the LLM, the client shows the request to the user, who approves or modifies it. The LLM then returns two tool uses, `call_abc123` for Paris and `call_def456` for London. The user reviews this generation too, and the client delivers the approved response by replaying the request as a new `tools/call` (id 2).

The server runs both lookups and sends another sampling request, appending the assistant message and then this user message:

```json
{
  "role": "user",
  "content": [
    {
      "type": "tool_result",
      "toolUseId": "call_abc123",
      "content": [{ "type": "text", "text": "Weather in Paris: 18°C, partly cloudy" }]
    },
    {
      "type": "tool_result",
      "toolUseId": "call_def456",
      "content": [{ "type": "text", "text": "Weather in London: 15°C, rainy" }]
    }
  ]
}
```

An array of `tool_result` blocks, each with its own `toolUseId`, is the valid way to return several results. Two edits would break it. Placing `{"type": "text", "text": "Here are the results:"}` in the outer array would mix content types. Dropping the `call_def456` block would leave London unresolved, and both results have to be present before the assistant's text comparison of the cities.